While Claude in Chrome, Anthropic's browser extension, sorts through his Gmail, Kwame works on a grant application in another tab. Every few minutes he flips back to see whether the scan has finished or is waiting on him, and the checking breaks his concentration.

The fix is in the extension settings, where he can turn on notifications. With them enabled, Claude in Chrome alerts him in two cases: when Claude finishes a task and when it needs his approval. For an email cleanup, a desktop notification appears once the list of flagged messages is ready to review.

Claude continues scanning when he is in other tabs as long as Chrome is open, so Kwame can stay with his application and return when the alert arrives.